During code review on a pet-adoption site, an engineer notices a Java loop that takes name and value pairs from a public web form and attaches each one to the outgoing Claude request as an extra header. The author calls it a convenience.

The loop uses `putAdditionalHeader()`, one of the Anthropic Java SDK's `putAdditional` methods for undocumented parameters. Its relatives include `putAdditionalQueryParam()` and `putAdditionalBodyProperty()`. For security reasons, these methods are meant for trusted input data only, and two behaviors explain why. First, a value passed in can replace one that the client sets, such as a header, so a form visitor could override something the application depends on. Second, when the same name has already been set on the builder, the SDK can send both values. The reviewer asks for the loop to be removed and for any extras to come from values the team controls, as in `.putAdditionalHeader("Secret-Header", "42")`.